**Q: New to the MCP Inspector. How do I save a local server that needs an API key so I can refer to it by name later?**

Use the CLI's `servers/add` method. Put the command that starts your server first, add environment values with `-e`, then pass `--method servers/add` and give the entry its name with `--server`:

```bash
mcp-inspector --cli node build/index.js -e API_KEY=secret --method servers/add --server my-server
```

This saves an entry called `my-server` in the catalog, the Inspector's list of saved servers, and `API_KEY` goes to the secret store. Nothing is connected. Without a global install, run `npx @modelcontextprotocol/inspector` in place of `mcp-inspector`. The add is refused if you pass `--config`, or if you supply `-e` values while the secret store is in-memory.